An open-source maintainer is about to share his Claude Code plugin and wants others to see who wrote it, what it does and which release they have. The plugin-structure skill from Anthropic's plugin-dev plugin recommends adding metadata to `plugin.json` beyond the required `name`:

```json
{
  "name": "plugin-name",
  "version": "1.0.0",
  "description": "Brief explanation of plugin purpose",
  "author": {
    "name": "Author Name",
    "email": "author@example.com",
    "url": "https://example.com"
  },
  "homepage": "https://docs.example.com",
  "repository": "https://github.com/user/plugin-name",
  "license": "MIT",
  "keywords": ["testing", "automation", "ci-cd"]
}
```

These fields are recommended, not required. The `author` value is an object holding `name`, `email` and `url`. The `version` follows semantic versioning in the form MAJOR.MINOR.PATCH, so a first release could read `1.0.0`. The `keywords` array is used for plugin discovery and categorization, so he should choose words that describe what his plugin does.